# When the Zoom SDK Fails to Load on a Web Page

The Zoom plugin is a partner-built Claude plugin in Anthropic's knowledge-work-plugins GitHub repository, intended for planning, building and debugging Zoom integrations. Its virtual-agent skill includes a web troubleshooting page, stored at `partner-built/zoom-plugin/skills/virtual-agent/web/troubleshooting/common-issues.md`, that covers four common issues: `window.zoomCampaignSdk` being undefined, CSP blocking the SDK, a campaign not triggering, and third-party link behavior. The first two concern whether the SDK (software development kit) is available on the page at all.

## An undefined `window.zoomCampaignSdk`

The guide gives two checks for the case where `window.zoomCampaignSdk` is undefined. One concerns delivery: the developer confirms that the script URL is reachable and is not blocked. The other concerns timing: the developer confirms that initialization completed before any method calls were made.

## A CSP that blocks the SDK

CSP stands for Content Security Policy, the set of directives that tell a browser which resources a page may load. When CSP blocks the Zoom SDK, the guide's fix is to add directives for the paths that the SDK requires. It names five kinds of path: script, connect, media, font and image.

Adding the directives is followed by a second step. The guide says to re-test with the browser console open and to look there for policy errors involving wasm (WebAssembly) or websockets.